A product designer named Tobias is sketching the screens for a recruiting tool. Recruiters will let the tool work with Zoom in their name, and he needs to know what happens between the first click and the first working call.

That pattern is OAuth 2.0, which the authentication reference in the partner-built Zoom plugin for Claude (Anthropic's knowledge-work-plugins repository) assigns to apps that act on behalf of users. The reference describes six steps:

1. The user clicks "Connect with Zoom".
2. The app redirects to the Zoom authorization URL.
3. The user grants permission.
4. Zoom redirects back with an auth code.
5. The app exchanges the code for an access token.
6. The app uses the token to call APIs.

The user's permission comes before any code is issued, and the auth code has to be traded for the access token before API calls begin.